Students using a language-tutoring app chat across many days. The first message in each chat holds a lesson introduction, which the app rebuilds from a template every time the student returns. The developer has just improved that template.

Rebuilding is risky with Claude's preserved thinking, in which earlier `thinking` blocks are sent back and the Claude API's prefix check confirms that the conversation before each block is unchanged. In a running conversation, the opening message should stay as last sent. The developer saves the text that was actually sent, replays it verbatim, and applies the improved template to new chats.

One exception exists: deliberately moving a file out of the opening message or out of `system`. That move is still an edit that invalidates all earlier thinking, so it comes with deleting all earlier `thinking` and `redacted_thinking` blocks, once and between tool rounds, as a recorded strip.